**What a running session does during a bootstrap outage**

Users who already received working configuration in the current Claude Desktop session keep it when a later refresh from the bootstrap server doesn't succeed. The app continues with the most recent good response and tries again. That fallback is limited to the session, because the app holds the response in memory and doesn't save it for the next launch. The degraded state is reserved for a session that has not had a single usable response. This is Claude Desktop's handling of a failed re-fetch.